While writing a shared HTTP wrapper for his team's admin scripts, Kwame has to decide which headers are mandatory for each call. One script lists the automation identities in the company's Anthropic organization, and he is unsure whether it must send a version header.

For the Claude API's List Service Accounts endpoint, `GET /v1/organizations/service_accounts`, the `anthropic-version` header is an optional string. Anthropic's example request includes it with the value `2026-10-21`:

```bash
curl https://api.anthropic.com/v1/organizations/service_accounts \
    -H 'anthropic-version: 2026-10-21' \
    -H "Authorization: Bearer $ANTHROPIC_API_KEY"
```

Kwame can mark the version header as optional in his wrapper and use `2026-10-21` when he sends it. The credential is a firm requirement: an OAuth access token with the `org:admin` scope. The endpoint does not accept an Admin API key in its place.